Counting target models and counting guides gives different answers for Claude upgrades. There are five models to migrate to, yet Anthropic provides four guides. The gap comes from one pairing: Claude Mythos 5.2 shares a guide with Claude Fable 5.2. The remaining three models, Claude Haiku 5.5, Claude Sonnet 5.6 and Claude Opus 5.6, get one guide apiece. Together these four make up the Claude Platform migration guides.